**Ranking the most-used plugins**

A top-N plugin ranking from the Claude API's Get Plugin Usage endpoint needs no explicit direction: when `order_by` names a metric such as `invocation_count`, results are descending by default. The endpoint's own sort column, `plugin_name`, is ascending by default. Either default can be overridden with `asc` or `desc` in the `order` parameter, which acts on the default field if `order_by` is absent. That `order`-only form returns 400 alongside `group_by[]` or a `product`, `rbac_group_id` or `user_id` filter.

```
GET /v1/organizations/analytics/plugins?date=2026-03-02&order_by=invocation_count&limit=10
```